A university IT technician named Owen enabled slide decks for faculty in Claude Desktop on third-party (3P). He assumed that brand templates would stay unavailable because he never wrote a setting for them, much as Design and Slides themselves are off by default. Then a lecturer mentioned adding her own template folder in Settings.

What she added is a design system, a set of brand and style templates that Claude follows when it makes designs and slides. Omitting the key didn't disable the feature, because design systems are on while `artifactsDesignSystemsEnabled` is unset. To turn them off, Owen has to set the value explicitly:

```json
{
  "artifactsDesignSystemsEnabled": false
}
```

This key needs Claude Desktop 19.9903.0 or later. Slides remains available to the faculty after the change, and Claude Desktop deletes none of the lecturer's earlier work.